**Boxes that land up and to the left of their target**

If boxes from the Claude API sit too high and too far left on a large photo, while small photos look right, a downscale is the likely cause. An image beyond the model's limits (a maximum long edge and a maximum visual-token count, higher on Claude 4.7 and later models than on others) is shrunk before Claude sees it. Positions are then counted from the top-left origin of that smaller version and need converting back. Images inside the limits skip this step, so their values match directly. The frame of reference is always the image Claude processes.